Midway through a conversation, a user's questions get harder, and routing the next turn to a stronger Claude model looks tempting. On the Claude API that switch has costs: the prompt cache starts over, and for many pairs of models the earlier model's thinking is dropped. Adjusting effort within the conversation is the recommended alternative, and its per-message form keeps the cached prefix. The rule is to choose the model per conversation; different types of traffic remain free to use different models.